Looking at a regional sales summary, an account manager notices that regions with more store visits also show higher average spending. He asks Claude, working with Anthropic's data plugin from anthropics/knowledge-work-plugins, whether one customer who visits often can therefore be expected to spend a lot. The plugin's statistical-analysis skill addresses this under the heading "Ecological Fallacy", the error of reading a group-level pattern as a statement about single members. It tells Claude to be careful about applying group-level findings to individual cases, because aggregate trends may not hold for individuals. The regional summary describes regions as wholes, and the question concerns one person. The finding can be stated at the level where it was measured, as a pattern across regions, without being presented as a prediction about that particular customer.